**`requests` as the fourth field of `cost`**

`requests` accompanies `amount`, `list_amount`, and `currency` in the `cost` object that `GET /v1/organizations/analytics/cost` returns on each row. The endpoint is part of Claude Platform's beta Usage and Cost Analytics API. Two groupings empty the field: when `group_by[]` includes `cost_type` or `token_type`, `requests` is `null` across the entire response. Either dimension alone is enough to cause it.